**Q: Reviewing a Claude Code hook config. `"args": []` looks like dead weight. Safe to delete?**

Leave it in, because the empty list has an effect. In a Claude Code command hook entry, which names a script to run before Claude acts, an empty `args` list makes Claude Code run the script directly instead of through a shell. Here it is in an entry for a release gate:

```json
{ "type": "command",
  "command": "${CLAUDE_PROJECT_DIR}/.claude/hooks/release-gate.sh",
  "args": [],
  "onFailure": "block" }
```

With this entry, Claude Code launches `release-gate.sh` itself, with no shell in between. The script has to be executable, so run `chmod +x` on it. The neighboring `onFailure` key is a separate setting and needs Claude Code 2.1.295 or later.